**Managed settings for enforced `Read` deny rules in Claude Code**

Managed settings are the Claude Code settings scope that user and project settings cannot override. Setting `Read` deny rules there, meaning `permissions.deny` entries that block Claude from opening matching files, enforces them for everyone and in every session on the machine. The other placements are narrower: a committed `.claude/settings.json` covers people working in the repository, and `.claude/settings.local.json` covers only you.